**Billable output versus the streamed thinking estimate**

For an authoritative output token figure in the beta Claude Messages API, a client reads `usage.output_tokens`. The running thinking estimate that streams under the `thinking-token-count-2026-05-13` beta cannot replace it: the counts come at a rate-limited cadence, and every one is a non-negative multiple of a fixed quantum. That imprecision is intentional, since the value is meant only as a display hint and is not billable. The estimate in question is `estimated_tokens` on `thinking_delta` events.